**Which filters work with `order_by=updated_at`?**

*Tried adding `user_ids[]` to my Compliance API remote session poll and got a 400. Then I removed `order_by` but kept `updated_at.gte`, and got another 400. What combinations are legal?*

Each attempt broke one of two rules on `GET /v1/compliance/apps/sessions/remote` (Claude Enterprise):

- When you sort with `order_by=updated_at`, the sole additional filter permitted is `organization_ids[]`. That rules out `user_ids[]`, `project_ids[]` and the `created_at` range parameters.
- The `updated_at.*` filters, such as `updated_at.gte`, are valid only together with `order_by=updated_at`.

Either violation yields a 400. A valid poll therefore sends `order_by=updated_at` with `updated_at.gte` or `updated_at.gt`, optionally narrowed by organization. Plan your polling frequency with one more constraint in mind: requests in this order are subject to their own rate limit.